**When the upstream API call fails, Anthropic's sample TypeScript MCP tool just lets the exception propagate, doesn't it?**

It doesn't. The sample handler in the Node/TypeScript guide of Anthropic's mcp-builder skill (v1 of `@modelcontextprotocol/sdk`) wraps its logic in try/catch. On failure it passes the error to the `handleApiError` helper and returns the result as text content instead of throwing:

```typescript
} catch (error) {
  return {
    content: [{
      type: "text",
      text: handleApiError(error)
    }]
  };
}
```

An empty search is also answered with plain text. When no users come back, the handler returns early:

```typescript
if (!users.length) {
  return {
    content: [{
      type: "text",
      text: `No users found matching '${params.query}'`
    }]
  };
}
```